Each search comes back empty for an agent that compiles concert listings for a city events calendar. The developer has confirmed that both web tools are switched on in the agent's toolset:

```yaml
configs: [{name: web_fetch, enabled: true}, {name: web_search, enabled: true}]
```

Enabling the tools is only half of the setup in Claude Managed Agents. This agent's environment, the sandbox config, uses `limited` networking, which restricts `web_search` and `web_fetch` to the hosts in `allowed_hosts`. When that list has no hosts, the tools return no page and no search result.

The remedy is to add each venue's site to the environment's `allowed_hosts`. Doing so also opens those hosts to the sandbox. Since the venues are known in advance, they belong in the tool's `allowed_domains` setting too.